Helping users search their finances and find their way around the app was the original purpose of the conversational assistant that the neobank bunq released in 2023 under the name Finn. The bank's ambitions went further, Anthropic's customer story on bunq explains. It went on to build a multi-agent system able to investigate issues, process documents and execute complex banking operations, acting securely on a user's behalf provided that the user asks for it.